`/ai-governance-legal:policy-monitor`, the command for the policy-monitor skill in Anthropic's claude-for-legal repository, is meant to be run weekly to catch drift between a company's AI policy and its practice. Users arrange that cadence themselves by setting up a recurring reminder in their own scheduler. Scheduled execution requires a scheduled-tasks integration, and the ai-governance-legal plugin does not bundle one.